**How a `Read` deny rule blocks a Claude Code memory file**

A `Read` deny rule in Claude Code keeps a memory file from loading in two cases: the rule matches the path as it's written, or it matches the destination of a link on that path. Restoring the file's instructions takes two steps, first narrowing or removing the rule and then beginning a new session. If you want the block, the session simply runs without those instructions. An interactive session reports this case as `Instruction file not loaded (a Read deny rule covers it):`.